`partialJSON` and `MessageAccumulator` are the two routes to tool input in a streamed Claude API response with the Anthropic PHP SDK. The first is live: each `InputJSONDelta`, the delta type for tool input, exposes a raw fragment as `$event->delta->partialJSON`. The second comes at the end: `MessageAccumulator`, the helper that assembles stream events into the final message, supplies the input already parsed. That parsed input is empty when the JSON was invalid, so code must validate it before running the tool.